**Will my script stop when the Claude plan is cancelled?**

Amara looks after tooling at a small design agency on a Claude Team plan. A script she wrote draws on the monthly allowance for programmatic use that comes with the plan. The owner is ending the plan, and Amara needs to know whether the allowance disappears that same day.

It doesn't vanish immediately. The allowance is the monthly API credits included with Claude Max, Ultra, and Team plans. When one of these plans is cancelled or refunded, new monthly credits stop arriving, while credits already on the account stay usable until they expire. Expiry comes at the end of each billing cycle. Amara can therefore keep spending what is there until that point, but should expect no further monthly credits. The leftover credits can't be refunded, because they weren't purchased.